Getting Zoom meeting artifacts into an internal compliance pipeline is the aim of one desktop app design built on Zoom's Meeting SDK for Electron. Capture is done by the recording and raw data modules, and joining is handled by a controlled flow for operator accounts. This pattern is named the "compliance-focused recorder assistant" on the High-Level Scenarios page of the Meeting SDK Electron skill, which belongs to the Zoom plugin for Claude in the `anthropics/knowledge-work-plugins` GitHub repository.